A hobbyist has wired a custom sound generator into a Windows app for a remote board-game night. The code compiles and the source registers without error, yet nobody in the session hears anything. The Zoom plugin's "Send Raw Audio" example, in anthropics/knowledge-work-plugins, names a cause for no audio output: `startAudio()` was not called after setting the source.

In the Zoom Video SDK for Windows, `setExternalAudioSource()` sets the virtual mic, an object implementing `IZoomVideoSDKVirtualAudioMic`, as the audio source. Calling `audioHelper->startAudio()` afterwards is required, and it triggers the mic's `onMicStartSend` callback. In the example's `VirtualMic` class, that callback launches the thread that sends audio chunks. The fix is one line:

```cpp
audioHelper->setExternalAudioSource(virtualMic);
audioHelper->startAudio();  // Required!
```